**Q: I've seen Managed Agents custom tools used to call Linear's GraphQL API from the host. Is that trick only for HTTP APIs? I'd love the agent to trigger `gh` and some eval scripts on my box.**

It isn't limited to HTTP. The same shape works for third-party APIs such as Linear's, the `gh` CLI, local eval scripts, or anything else that needs host-side auth or binaries.

The flow in Claude Managed Agents stays identical. You declare a `type: 'custom'` tool on the agent with no credentials. Your process reads the session's event stream, and when an `agent.custom_tool_use` event arrives with `evaluated_permission` set to `'allow'`, it does the work. Only that step changes: it runs `gh` or your script in place of a GraphQL request. The output returns in a `user.custom_tool_result` event.